`min_price_basis` is a field that says whether a listing's price floor is the item's cost or a store rule. It appears in the pricing-promotions skill of the merchant agent in Anthropic's anthropics/commerce-agents repository, which tells Claude to say which of the two applies when a floor decides the answer. According to the same skill, standing repricing rules and price bands belong to the host's configuration. They reach the agent only as the range and caps that pricing context, from `get_pricing_context`, returns.